Staying within output token limits and recovering from an interruption are two design goals of a Claude Code skill that drafts clinical trial protocols. It builds the document module by module to meet the first, and it lets a stopped workflow pick up at any step to meet the second. This modular, waypoint-based design belongs to the Clinical Trial Protocol skill in the Claude for Healthcare plugin, hosted in the anthropics/healthcare repository.